**Timing question: when my Claude Tag delete call returns, has all of the channel's data already been wiped?**

Only part of it is gone at that moment. The channel's settings and its Bundle attachments disappear at once. The rest of the data being removed, such as sessions, memory, and routines, is deleted in the background.

From the removal onward, any request that uses the channel's `slch_` ID returns `404`. That status shows the channel was removed, but it starts before background deletion is necessarily finished. Some data can also remain after removal, such as files on self-hosted runners. The Claude Tag API is in beta and available to Claude Enterprise organizations only.